Opening a page with Claude's fetch tool is an example of access that a host-blocking rule in Claude Tag leaves unstopped. Dependability also drops when the rule covers just part of a host, and some tools can break. These limits apply to the block entry, the type of domain entry that refuses requests, so check which requests domain entries don't cover before relying on one. The beta Claude Tag API that creates them serves only Claude Enterprise organizations.